**Troubleshooting the Claude bash tool**

These entries cover the bash tool (`bash_20250124`), in which Claude requests shell commands and your application runs them and returns a `tool_result` block.

*Symptom: a command never finishes.* Check whether it is interactive. The session can't run `vim`, `less`, a password prompt or any command that waits for stdin. Such a command blocks the session, so give each command a deadline, kill the shell when it passes, restart the session and return the message with `is_error` set to `true`.

*Symptom: a desktop program is of no use in the session.* The session is command-line only. GUI applications aren't supported.

*Symptom: the request carrying a tool result is rejected after a noisy command.* The Claude API does not trim tool results, and it refuses oversized requests. Truncate in your own code first, for example in Python:

```python
def truncate_output(output, max_lines=100):
    lines = output.split("\n")
    if len(lines) > max_lines:
        truncated = "\n".join(lines[:max_lines])
        return f"{truncated}\n\n... Output truncated ({len(lines)} total lines) ..."
    return output
```

*Symptom: Claude has no knowledge of progress on a long job.* Command output isn't streamed to Claude. It arrives only with the `tool_result` in the following request.

*Symptom: a file created with the code execution tool is missing from the shell.* When both tools are in use there are two environments: your local bash session and Anthropic's sandboxed container. They share no state, so a file written in one is not present in the other.